**For debugging I want the HTTP verb, the URL and the status code of my Claude calls in Python. Which attributes hold those inside a middleware?**

In an Anthropic Python SDK middleware (a function that runs around each request), read `request.method` and `request.url` before you forward the request. The status is `response.status_code`, found on the object that `call_next(request)` hands back.

```python
from typing import Any

from anthropic import APIRequest, APIResponse, CallNext


def debug_middleware(request: APIRequest, call_next: CallNext) -> APIResponse[Any]:
    target = f"{request.method} {request.url}"
    response = call_next(request)
    print(f"{target}: {response.status_code}")
    return response
```

Keep the final `return`. The middleware gives back either the response it got from `call_next(request)` or a replacement for that response. Register the function with `Anthropic(middleware=[debug_middleware])`.